**Code review: user profile handling in Python (Claude API, no SDK)**

The submitted code builds a body for `POST /v1/user_profiles`, the Create User Profile endpoint, and inspects the parsed JSON response in `profile`. No beta header is sent. The customer is a company to which the platform resells Claude access.

```python
body = {"name": "Example User", "country": "US", "reference_id": "user_12345"}

has_email_hash = "email_hash" in profile["external_user_details"]
red_team = profile["programs"]["cyber"]["status"] == "active"
```

**Field placement.** `name` is correct at the top level, as `metadata` would be. `country` and `reference_id` must move into `external_user_details`, along with `account_status`, `entity_type` and `onboarded_at` when those are sent.

**Missing `access_type`.** Leaving it out yields `application`, which describes an individual end-user of the platform's product. A resale customer is `passthrough`.

**The key check is always true.** The response includes every `external_user_details` field, and an unsent `email_hash` or `name_hash` arrives as `null`. Test the value.

**Program status is not tier status.** The Cyber Verification Program object can read `active` with tiers `a`, `b` and `c` all `inactive` and `requirements` set to `null`, when the profile has only the program's access to earlier models. Red Team Access is tier `b`, and no tier implies another. Also, `cyber` is `null` for a profile with no status in the program, and `tiers` is `{}` on a response that does not report tiers, which does not mean inactive. Only retrieving the profile gives the full answer.

```python
body = {
    "access_type": "passthrough",
    "name": "Example User",
    "external_user_details": {"country": "US", "reference_id": "user_12345"},
}

has_email_hash = profile["external_user_details"]["email_hash"] is not None
cyber = profile["programs"]["cyber"]
tier_b = cyber["tiers"].get("b") if cyber else None
red_team = tier_b["status"] == "active" if tier_b else None  # None: not reported
```